Someone asking in Slack what a runbook or policy says can get a reply from Claude that points to where the answer came from, provided a docs service such as Google Drive, Notion, or Confluence is connected. Someone asking about numbers in everyday words can get back a chart, produced from a query that Claude runs against the warehouse, provided a data warehouse is connected. On Team and Enterprise plans, these are the Claude Tag use cases "Find answers in your docs" and "Answer data questions."